The infrastructure team at a solar panel installer issues server certificates itself, including the one for its MCP tunnel in Claude Enterprise. One install of the tunnel stack runs on Helm and another on Docker Compose, both on release 3.0.0 or later. The team is unsure which deployment-specific command identifies each install's certificate authority (CA).

With your own server certificate, the deployment type makes no difference, and a single command serves both. From the directory that holds `ca.crt`, run:

```bash
openssl x509 -in ca.crt -noout -fingerprint -sha256 | cut -d= -f2 | tr -d : | tr A-F a-f
```

That `ca.crt` must belong to the CA that signed the `tls.crt` deployed on the install being checked. The 64 hexadecimal characters printed point to the matching CA under **Certificates** on the tunnel's page. Run the check for each install before an Owner revokes a CA, as installs using a revoked CA fail requests immediately.